Finding no matching key on the first try is not yet grounds to reject an ID token from the Sign in with Claude beta. A manual verifier fetches the keys once more from the discovery document's `jwks_uri` and looks again for one with the header's `kid` and `alg`. Rejection follows when that second lookup also fails. The reason for the refetch is key rotation.